**Attribute Mappings → To App: the email mapping for Claude SCIM**

Attribute Mappings → To App, in the Okta app for Claude, sets which Okta field SCIM provisioning uses for a person's email. SCIM is the automatic provisioning available on Enterprise plans and eligible Console organizations. The email attribute there should map to `user.email`, the same field used in the SAML assertion for single sign-on, because SCIM and SAML must draw email from one Okta field. A common misconfiguration has SCIM on `user.login` while SAML is on `user.email`, which can leave people unable to log in after provisioning.